**Reading an unexpected floor view in the daily production report**

This guide works back from what the `daily-production-report` skill shows to what is missing in its inputs. The skill belongs to the claude-for-manufacturing plugin, and its floor view, drawn at step 9a, follows the fallbacks in the floor layout contract.

**The floor view is not there, and one line replaces it.** The line reads "No floor layout is on file. Attach a floor plan (PDF or image) to set one up." It means the plant profile holds no `### Floor layout - <site>` section at all. Nothing else in the report is affected. A layout is written only in an attended setup turn, after the person confirms the matches and types a name or role.

**An irregular area is drawn as a box.** Check the `Zones` header. Each zone is stored as `Name (x,y,w,h)`, and an irregular one may add outline points: `Name (x,y,w,h) [x1,y1 x2,y2 ...]`. Without those points, the skill draws the zone's box.

**The view does not follow the drawing's own proportions.** Look for the `Aspect` header, the drawing's width divided by its height, which the schematic keeps at any width. In its absence the skill falls back to the bounding box of all zones.

**A grey machine reads "OEE N/A".** The machine does have a row in the figures block, but its OEE (overall equipment effectiveness) value is missing. Availability is still displayed for that machine, and the reason for the missing OEE is listed.